`metadata` on a Claude Managed Agents agent stores arbitrary key-value pairs: no more than 16, with keys of up to 64 characters and values of up to 512. It is optional in `agents.create()`, as are `description` (up to 2048 characters) and `system`, the system prompt that defines the agent's behavior (up to 100K characters). A TypeScript SDK example that sets the prompt:

```ts
const agent = await client.beta.agents.create({
  name: "Coding Assistant",
  model: "claude-opus-5-6",
  system: "You are a helpful coding agent.",
});
```